Any beta named with the prefix `user-profiles-` is best omitted from the Claude API request that reads a zero data retention (ZDR) approval. Some betas with that prefix remove the approval status from the user profile response. This matters to a platform whose customers (end customers) apply to Anthropic for ZDR, because a profile with no status means that the end customer's requests stay in the workspace with 30-day retention.